**Docker, databases, and utilities in Claude Code cloud sessions**

Docker is pre-installed in Claude Code cloud sessions as docker, dockerd, and docker compose. Two databases are included, PostgreSQL 16 and Redis 7.0. Neither database is running by default, so ask Claude to start the one you need. The command-line utilities on the session VM are git, gh, jq, yq, ripgrep, tmux, vim, and nano.